**Q: Names of the agents in PR Review Toolkit?**

The PR Review Toolkit plugin, listed in the Claude plugin marketplace on claude.com, contains six agents for reviewing pull requests:

1. Comment Analyzer
2. PR Test Analyzer
3. Silent Failure Hunter
4. Type Design Analyzer
5. Code Reviewer
6. Code Simplifier

In that order, their subjects are comment accuracy, test coverage, error handling, type design, compliance with project guidelines, and simplification opportunities. Three of the names end in "Analyzer" (Comment, PR Test and Type Design), and two begin with "Code" (Reviewer and Simplifier). Silent Failure Hunter is the remaining one.